A platform lead named Tomasz plans to run the same store assistant in three ways and worries that a tool might behave differently on each one, or that an exception might escape and kill a conversation. He wants to know where tool calls actually execute.

In the reference agents of anthropics/commerce-agents, every call on every path goes through one place: the role executor. For a shopping agent it is `ShoppingToolExecutor` in `shopping_agent/executor.py`, and for a merchant agent it is `MerchantToolExecutor` in `merchant_agent/executor.py`. Both are built over `BaseToolExecutor` in `commerce_common/execution.py`. The Messages API runtime, the Agent SDK toolset and the MCP server all call the same `execute` method, and `execute` never raises. Tomasz therefore has a single code path to read and test for tool execution, whichever of the three paths he deploys.